To keep an agent away from real customer tables, a food-delivery team rents a throwaway hosted database and cache just for trying out schema migrations. A cloud sandbox in Claude Managed Agents (beta), the isolated Linux container of a `cloud` environment, can play that role locally. PostgreSQL 16 is installed with both the server and the `psql` client, and Redis 7 is installed with both the server and `redis-cli`.

Neither server is running by default. The agent's instructions should tell it to start PostgreSQL and Redis before it applies a migration or connects a client. For a lighter scratch store, SQLite is available through language bindings, such as Python's `sqlite3` module:

```python
import sqlite3
```

These databases are pre-installed only in `cloud` environments, not in self-hosted sandboxes.